A customer-managed key is one of two extra data controls open to a Claude Platform organization whose workspace remains on Anthropic-managed storage. The other is switching off Anthropic Human Review, in which a small, specialized Anthropic team can review the findings of automated safety monitoring. Neither changes where the data is stored: the workspace isn't on Enterprise Frontier Safeguards (EFS, in beta), which uses customer-owned storage. The arrangement that offers these two controls is Enterprise Data Controls.